Before any set of general ledger and subledger breaks passes from the orchestrator to the `resolver`, which writes the exception report, every break gets an independent second check against trusted sources. Anthropic's GL Reconciler managed-agent template, in the GitHub repository anthropics/financial-services, gives that re-verification step to a component called the `critic`.